**Q: Since the server decides when to create an MCP task, I can just return one for any slow call, right?**

Only for clients that declared support. In the MCP Tasks extension the server does choose per request whether to create a task, but there is a check first. Before returning a `CreateTaskResult` (the response with `resultType: "task"`), your server must verify that the client included `io.modelcontextprotocol/tasks` in its per-request capabilities. Look in the `extensions` field of `io.modelcontextprotocol/clientCapabilities` in the request's `_meta`.

If the extension is missing there, never return a task to that client, however slow the operation is. Advertising the extension in your own `server/discover` capabilities isn't sufficient, because task support requires explicit opt-in from both sides.